**Q: If I let a team lead run smart reports on their group, will they see who's who by name or email?**

Only if your organization has turned on **Allow attribution to individual users**, and that setting is off by default. In Claude Enterprise, a delegate (a non-admin given access to report on specific groups, departments, or cost centers) can see individual users' names or emails only while it's on. The attributed view, which shows user emails and session IDs, appears under the same condition. Smart reports are meant for understanding adoption and planning investment in Claude. They aren't designed for, and should not be used for, evaluating individual performance or making employment decisions.